Tomás has inherited the cloud admin job at a regional retailer. He knows the company gets Claude through Google Cloud, but the person who arranged it has left, and he has no application code to inspect. He does have console access.

The Google Cloud console can tell him which of Google Cloud's two Claude services the company uses. One place to look is Model Garden, the part of the console where each model has its own card. Claude models in Model Garden are the sign of the Google managed service, where Google operates the models as part of Agent Platform (formerly Vertex AI). The other service, in which Anthropic operates the Claude API, appears in the console as the option labeled Anthropic managed.

The answer decides which setup steps Tomás follows, because the two services are set up differently.